The browser use tool is a client-side tool of the Claude API. "Client-side" means that the developer's application does the executing: it runs the browser, and Claude drives that browser by requesting actions through tool calls. Claude asks for a step such as navigating to a page or clicking an element, the application performs the step in its own browser, and the outcome goes back to Claude as a tool result.